A cloud scheduled task in Claude Code is a saved configuration with three parts: a prompt, one or more repositories, and a set of connectors. The configuration is packaged once, and from then on Claude Code runs it automatically. These tasks were formerly called routines, and that earlier name still appears, for example in the address claude.ai/code/routines. The feature is in research preview, so its behavior, limits, and API surface may change.